`client.beta.sessions.events.stream(session.id)` in the TypeScript SDK is awaited to open a Claude Managed Agents (beta) session's event stream, and `client.beta.sessions.events.send` takes the session ID plus an `{ events: [...] }` object. The stream is read with `for await`, labeled `loop`, which lets `break loop` exit the iteration from within `switch (event.type)`. Below, `task` is the request text.

```typescript
const stream = await client.beta.sessions.events.stream(session.id);
await client.beta.sessions.events.send(session.id, {
  events: [{ type: "user.message", content: [{ type: "text", text: task }] }],
});
loop: for await (const event of stream) {
  switch (event.type) {
    case "session.status_terminated":
      break loop;
  }
}
```